**Q: Too many specialist agents. How do we cut down, and which ones get merged first?**

On the way to a single agent loop, Anthropic's October 2026 guidance lists three routes: merge domain subagents, call them as tools, or replace them with skills and tools. For merging, build a small end-to-end eval before the first merge. Then fold in by shared context, starting with the subagents that get the most use. Good candidates are specialists that chain on each other's output, touch the same data, or are often called together. Anthropic's example: if a significant share of production traffic is one specialist followed by a second, the two form a tightly coupled pair and are a candidate to merge into one domain agent.